Data retention requirements and breaking changes are both worth checking ahead of adopting Claude Opus 5.6, Claude Fable 5.2, or Claude Mythos 5.2, and each check has its own condition. The data retention check applies to an organization with a zero data retention (ZDR) arrangement, which reviews the model's requirements before using it. The breaking-changes check applies to anyone moving existing code, who finds those changes in the migration guides.